A platform lead shipped a fix an hour ago, and now the same errors are back. He wants to know where the incident stands and what it takes to finish it for good.

The incident state diagram in `ONBOARD.md`, from Anthropic's oncall-kit, covers channels that run the lifecycle sweep. An incident becomes `active` when a human declares it. Shipping a fix, also a human step, moves it from `active` to `mitigated`. If the symptom comes back, it returns from `mitigated` to `active`, which is his situation now. An incident that went `stale` after a quiet spell goes back to `active` when a human posts an update.

The final state is `resolved`. An incident gets there when a human confirms that a `mitigated` incident is done, or when a human closes an `active` or `stale` one.